**Troubleshooting: Claude Code telemetry that seems to be missing data**

Several gaps in Claude Code's OpenTelemetry events are expected behavior rather than exporter failures.

*A user typed an `@`-mention, and no `claude_code.at_mention` event arrived.* Claude Code logs this event when it resolves a mention in a prompt, but some mentions exit early and log nothing. Permission denials, oversized files, PDF reference attachments, and directory listing failures are examples of such paths.

*Agent or MCP resource mentions stop at 100.* On each read of a prompt, Claude Code logs no more than 100 `claude_code.at_mention` events whose `mention_type` is `"agent"`, and no more than 100 whose type is `"mcp_resource"`. Mentions beyond either cap still resolve; only the event is omitted.

*A `claude_code.api_retries_exhausted` record has no `status_code`.* That attribute holds the HTTP status code as a number, and it is absent when the error was not an HTTP error. Read `error`, the final error message, instead. The record also carries `model`, `total_attempts`, `total_retry_duration_ms` (wall-clock time across every attempt), and `speed`, which is `"fast"` or `"normal"`.

*Different plugins all show the name `"third-party"`.* On `claude_code.hook_registered` events with a `hook_source` of `"pluginHook"`, `plugin.name` takes that placeholder for plugins that come from neither the official marketplace nor the built-in bundle. Setting `OTEL_LOG_TOOL_DETAILS=1` reveals the real names. Without that setting, distinct plugins can still be counted through `plugin_id_hash`, a deterministic hash of the plugin's name and marketplace that Claude Code sends only to the exporter you configured.